The head of sales at a growing business-software company remembers when the founders knew every client personally; now each of her staff covers dozens. Jack Stettner and Sam Brickman founded Ambral, an AI-powered account management startup in Y Combinator's W25 batch, for this problem. As business-to-business (B2B) companies scale, the founder-level customer intimacy that drives early growth becomes impossible to maintain, and account managers routinely juggle 50 to 100 accounts at once. "You can't give an effective account management experience with 1/50th of someone's attention," Stettner said in Anthropic's November 2025 article on startups building with Claude Code. He stated Ambral's aim directly: "We're trying to provide the experience of every customer having a one-to-one account manager."